An operations engineer at a bike-rental company pipes replies from many Claude API calls into one log processor. She wants a rule that picks out the replies confirming that an agent's saved memories were thrown away, without guessing from the URL that was called.

The `type` field gives her that rule. When a memory store is deleted through the beta endpoint `DELETE /v1/memory_stores/{memory_store_id}`, the Claude API returns a `BetaManagedAgentsDeletedMemoryStore` object whose `type` is `"memory_store_deleted"`:

```json
{
  "id": "id",
  "memory_store_id": "memory_store_id",
  "type": "memory_store_deleted"
}
```

Her processor can match that exact string, then read `memory_store_id` to record which store was removed. A log line with this type marks a permanent event, because deleting a memory store also deletes all its memories and memory versions and can't be undone.